**Questions and answers: code quality in Claude Code loops**

These answers reflect the Claude Code team's advice of June 30, 2026 on loops, which it defines as agents repeating cycles of work until a stop condition is met.

*What does output quality depend on?* It depends on the system around the loop. The team says Claude follows a codebase's existing patterns and conventions, so the codebase should be clean. Framework and library docs should be easy to reach, since they contain up-to-date best practices.

*How can Claude check itself?* A team can encode what good looks like in skills, turning manual review steps into a SKILL.md file for end-to-end checking. That should include tools or connectors for seeing, measuring or interacting with the result. Self-verification gets easier as checks become more quantitative.

*Why add a second agent for review?* The team's reasoning is that fresh context makes a reviewer less biased and leaves it uninfluenced by the main agent's reasoning. The options it names are Code Review for GitHub and the `/code-review` skill built into Claude Code.

*Can review be written into a prompt?* The team's example of a proactive loop, which runs with no human in real time, asks for a judge:

```
/schedule every hour: check #project-feedback for bug reports. /goal: don't stop until every report found this run is triaged, actioned, and responded to. When fixing a bug, use a workflow to explore three solutions in parallel worktrees and have a judge adversarially review them.
```

*What should follow a substandard result?* The team advises going beyond the individual fix and trying to encode it, so the system improves for all future iterations.